**`str_replace`, `insert` and the other memory commands**

`str_replace` and `insert` are two of the six commands supported by the Claude API memory tool. The remaining four are `view`, `create`, `delete` and `rename`. Together they let Claude create, read, update and delete files in the `/memories` directory, and those files persist between sessions. Because the memory tool is client-side, the developer's own implementation controls the storage that the commands act on, and that implementation is what keeps the files from one conversation to the next.